A regional sales representative splits his week between his car, a laptop at home and a phone in clients' lobbies. He would like to ask Claude for a presentation by speaking, and he needs to know on which of his devices that is possible.

The capability is called giving Claude tasks in voice mode, and Anthropic's changelog announced it as a beta on December 11, 2026. The beta is available in Claude for iOS and Android, Claude Desktop, the web and CarPlay. His phone is covered by the iOS or Android app, his laptop by Claude Desktop or the web, and his car by CarPlay if he uses it. He also needs a Pro, Max, Ultra or Team plan. To begin, he starts voice mode in a chat and says what he needs. The tasks count toward his usage limits.